**How do I stop re-explaining our forecast rules to Claude?**

Each cycle I tell it our scenario sensitivities and how we lay out the memo. Can it keep those?

Yes, by saving the work as a skill of your own. Start by telling Claude your rules for the forecasting task, such as those sensitivities and your memo format. That takes a few minutes of conversation. Then send a prompt like this:

```
Make what we've done in this task so far into a skill called /forecast-scenarios.
```

Review the skill that Claude creates, and save it yourself if Claude hasn't already done so. From that point on, `/forecast-scenarios` runs with your standards built in, so you no longer have to restate them every cycle.